**Q: I've been using the Claude app for a while and my chat history is getting messy. Is there anything I can do to tidy it up, or am I stuck with it?**

You have three ways to clean it up in the Claude app. You can rename an individual conversation, delete an individual conversation, or delete several conversations at once in bulk.

The two single-conversation actions start from the conversation itself: open it, click its name at the top of the screen, and pick "Rename" or "Delete".

Bulk deletion happens in a different place, the Recents list. Hover over the left side of the window, select "View all", check the selection boxes that appear when you hover over the conversations you no longer want, and click "Delete Selected".